# Reference card: screen and browser tools on Claude Sonnet 5

Claude Sonnet 5 supports computer use, in which the model works from images of a screen that the application sends it, and it also supports a browser use tool for tasks that happen inside webpages.

**Identifiers**

| Capability | Identifier | Kind |
|---|---|---|
| Computer use | `computer_toolset_20260801` | toolset |
| Computer use | `computer_20251124` | tool version |
| Browser use | `browser_toolset_20260801` | browser use tool |

The two toolset names end in the same digits, `20260801`, so the prefix is what tells them apart: `computer_` for computer use and `browser_` for work within webpages.

**Image resolution for computer use**

| Resolution | Role on Claude Sonnet 5 |
|---|---|
| 2576px / 3.75MP | The maximum |
| 1080p | A good balance of performance and cost in Anthropic's internal computer use testing |
| 720p | A lower-cost option with strong performance |
| 1366×768 | A lower-cost option with strong performance |

Computer use on Claude Sonnet 5 works across resolutions up to the maximum, so the table shows reference points and not the only sizes allowed. The 720p and 1366×768 rows are intended for workloads that are particularly sensitive to cost.

**Before settling on values**

None of these figures replaces testing on your own tasks, which is how the ideal settings for a use case are found. Resolution is one variable in such a test. Effort, the parameter that trades intelligence against token spend, is another, and trying different effort settings can help tune how Claude Sonnet 5 behaves during computer use.